# Design note: optional fields for a large custom tool catalog

**Context.** Our assistant sends many custom tools in the `tools` array of the Claude Messages API (`POST /v1/messages`). This note records how we set the optional fields, using one tool as the model for the rest.

```json
{
  "name": "draft_report",
  "description": "Create a draft report from a title and a body. The body holds the full report text, not a summary.",
  "input_schema": {
    "type": "object",
    "properties": {
      "title": { "type": "string" },
      "body": { "type": "string" }
    },
    "required": ["title", "body"]
  },
  "input_examples": [{ "title": "Q3 sales", "body": "Sales rose in July." }],
  "allowed_callers": ["direct"],
  "defer_loading": true,
  "eager_input_streaming": true
}
```

**Descriptions.** We write them in as much detail as we can. Performance improves with more information on a tool's purpose and use, and the prose can restate key parts of the schema, as it does for `body`.

**Deferred loading.** Rarely used tools get `defer_loading: true`, which excludes them from the initial system prompt. Such a tool loads only once tool search returns it via `tool_reference`.

**Streaming.** `draft_report` has a long input, so `eager_input_streaming: true` streams its parameters as they're generated, with types inferred along the way instead of the full JSON being buffered. Leaving the field null (the default) follows the beta headers, and `false` turns streaming off for the tool even under the fine-grained-tool-streaming beta.

**Other fields.** `allowed_callers` accepts `"direct"`, `"code_execution_20250825"`, `"code_execution_20260120"` or `"code_execution_20260521"`. That field and `cache_control` also exist on bash and code execution tools. `input_examples`, an array of objects, exists on custom tools and bash.